**Scheduled tasks for call prep**

A scheduled task runs call prep automatically in Claude Cowork. The user either asks Claude to set one up or opens Scheduled in the sidebar. An example request that uses /call-prep, the Sales plugin's call preparation skill:

```
Set up a scheduled task for every weekday at 7:30am: run /call-prep for each external meeting on today's calendar and write each sheet to the matching account's calls folder under Accounts.
```

Each weekday morning the skill then builds a sheet for every external call on that day's calendar.